# Beta headers in practice: opting Claude Haiku 5.5 into a task budget

Some Claude Platform capabilities reach developers before they join the standard API. A beta header is how a request gains access to such experimental features and new model capabilities. Task budgets make a compact example, because they need just one header value: `task-budgets-2026-03-13`.

A task budget tells the model how many tokens it has for a full agentic loop, including thinking, tool calls, tool results and output. In the Python SDK on the Claude API, the header value goes in `betas` and the budget goes in `output_config`:

```python
client = anthropic.Anthropic()

with client.beta.messages.stream(
    model="claude-haiku-5-5",
    max_tokens=4096,
    output_config={"task_budget": {"type": "tokens", "total": 30000}},
    messages=[{"role": "user", "content": "Triage the open bug reports."}],
    betas=["task-budgets-2026-03-13"],
) as stream:
    response = stream.get_final_message()

print(response.usage)
```

The `total` of 30,000 clears the minimum of 20,000 tokens; smaller values return a 400 error. Claude Haiku 5.5 treats the number as a target to pace against, and the API does not cut it off there. `max_tokens` remains the hard cap on each request.

The header is only half of eligibility, since the beta covers select models. Among Haiku models, Claude Haiku 5.5 is the sole entry, and among Sonnet models the entries are Claude Sonnet 5.6 and Claude Sonnet 5.5. These three have the widest possible reach. They are listed on the Claude API, Claude Platform on AWS, Claude Models on Google Cloud (Anthropic managed and Google managed) and Microsoft Foundry, whether hosted on Anthropic or on Azure.